A procurement manager at a logistics firm has been told to find add-on tools for the company's Claude rollout. He wants to know where to see what is on offer and how a purchase begins.

Anthropic points buyers to Claude Marketplace, which it describes as the place where teams find partner tools and services to help them get more from Claude. The partners are other companies, such as Datadog, Runway and Glean, that offer agents and products through listings there.

The steps are short. He can browse all agents and products on Claude Marketplace, and when one suits a team's needs, he can request to buy from its listing. Every listing accepts such a request. As of Anthropic's November 4, 2026 announcement, there were over 25 partner agents and products to browse.